**Q: I've shipped several Claude integrations and speed is under control. What's left is the occasional made-up detail in an answer. Which techniques bring that down?**

Made-up details like these are called hallucinations, and three techniques help minimize them in Claude's outputs. One is allowing uncertainty, meaning Claude is permitted to say that it isn't sure. Another is grounding responses in direct quotes, so an answer rests on the actual wording of the material it draws from. The third is verifying claims with citations. For a question about a product manual, for instance, you could let Claude express doubt, have it base its answer on quoted passages, and check each claim against a citation.